**Q: My plugin agent fires when I expect it to, which is great, but I'm not sure the instructions I wrote for it are complete. Is there a recommended way to test that part?**

There is. The agent-development skill in the plugin-dev toolkit for Claude Code plugins treats testing the system prompt, the Markdown body of the agent file, as separate from testing whether the agent triggers. To make sure the prompt is complete, it recommends five steps:

1. Give the agent a typical task.
2. Check that it follows the process steps.
3. Verify that the output format is correct.
4. Test the edge cases mentioned in the prompt.
5. Confirm that the quality standards are met.

The checks match parts of the skill's prompt template, which has process, output format, edge case and quality standard sections.